Out-of-memory errors, timeouts and image-pull problems are infrastructure failures, yet they "masquerade as test failures constantly", according to Anthropic's On-Call Kit. For that reason a summary line is not enough, and the investigator should fetch the complete log for one representative failure from the log store. The kit's fictional example reference `test-failures.md` titles this step "Read one failure honestly" and places it last among its four first checks.